Support tickets in a broadband provider's help desk stay open for days, with each `claude-sonnet-5-6` chat saved in a database. One chat hit the Claude API 400 "The block is bound to a different conversation". The developer sent `"drop_block"` once, saw success, and then watched the next message fail again.

The Claude API keeps no memory of `thinking.block_binding.prefix_mismatch_behavior` from one request to the next. The value `"drop_block"`, which discards thinking blocks invalidated by an earlier change, must accompany every later request in that conversation, along with the beta header `anthropic-beta: thinking-binding-controls-2026-08-01`:

```json
{
  "thinking": {
    "type": "adaptive",
    "block_binding": {
      "prefix_mismatch_behavior": "drop_block"
    }
  }
}
```

Repairing the code doesn't repair saved chats, which still hold the change. The developer should store the setting with each affected ticket's conversation and send it on resume, until the invalid blocks are out of the history.